Tomás has wired his loop to the auto claims tasks in the Claude Cookbooks `desk_agent` package. Some runs finish with an answer and some never submit one, and he needs a score for both.

The function `grade(item, recorded)` handles each case. Its second argument is the first recorder call, meaning the tool call through which the assistant submits its answer, written as `{"name": ..., "args": ...}`, or `None` when there was no such call.

```python
grade(item, {"name": name, "args": args})
grade(item, None)
```

It removes harmless differences of form, then checks the call against the task's answer key. The result includes `correct` along with diagnostic keys such as `ids_missed` and `amount_ok`. A task with no recorder call is wrong, and so is a task answered with the wrong recorder.